# How to Write an Approval Rule for MCP Tool Calls (Managed Agents, Rust)

Goal: answer paused tool calls in a Claude Managed Agents session (beta) with a rule that tells MCP tools apart by the server that hosts them.

**1. Import the types.** The Rust SDK keeps session event types in `anthropic::types::beta::sessions::events`. `BetaManagedAgentsStreamSessionEvents` is what you read, `BetaManagedAgentsEventParams` is what you send, and `EventSendParams` wraps the request.

```rust
use anthropic::types::beta::sessions::events::{
    BetaManagedAgentsAgentEvaluatedPermission as Permission,
    BetaManagedAgentsEventParams as UserEvent,
    BetaManagedAgentsStreamSessionEvents as Event,
    BetaManagedAgentsUserToolConfirmationResult as Decision, EventSendParams,
};
```

**2. Write the rule.** The server and tool names here are examples.

```rust
fn approve(name: &str, _input: &serde_json::Value) -> bool {
    name == "tracker/list_issues"
}
```

**3. Build a helper that sends the decision.**

```rust
let events = client.beta().sessions().events();
let confirm = |id: &str, allowed: bool| {
    let decision = if allowed { Decision::Allow } else { Decision::Deny };
    let event = UserEvent::user_tool_confirmation(id, decision);
    events.send(EventSendParams::builder().session_id(&session.id).events([event]).build())
};
```

**4. Match paused calls in the event loop.** A call is waiting for approval when `evaluated_permission` is `Some(Permission::Ask)`.

```rust
Event::AgentToolUse(call) if call.evaluated_permission == Some(Permission::Ask) => {
    confirm(&call.id, approve(&call.name, &call.input)).await?;
}
Event::AgentMcpToolUse(call) if call.evaluated_permission == Some(Permission::Ask) => {
    let name = format!("{}/{}", call.mcp_server_name, call.name);
    confirm(&call.id, approve(&name, &call.input)).await?;
}
```

The MCP event has `mcp_server_name` next to `name` and `input`, so the rule receives a combined server and tool name. It also receives the input, which a stricter rule can inspect.

**Warning.** `approve` may ask a person in place of applying a rule, but it must never return `true` for every paused call. When nobody is watching the run, deny.